A chess coaching app reviews game after game in a single conversation. The developer wants the history condensed exactly when a game review ends, never mid-analysis, and without making the player wait.

On-demand compaction in the Messages API puts the timing in the application's hands: it replaces earlier messages with a summary that Claude writes when the application asks. Its variant, background compaction, runs that request while the conversation continues on its full history, then swaps the summary in when it arrives. The player can start on the next game at once.

If timing didn't matter, threshold compaction on Claude Platform would be the automatic option. When the conversation reaches a token threshold, the API summarizes older context inside the request.